**How fast did Vulcan Technologies get traction, and how much did it raise?**

CEO Tanner Jones put the timeline at four months and the seed round at $11m. In Anthropic's November 2025 article on YC startups, he said: "In four months, with three founders, only one of whom was properly technical, we secured state and federal government contracts and raised an $11m seed round from some of the top VCs. None of this would have been possible without Anthropic's unbelievable tools." Jones credits Claude Code as a major component of the regulatory analysis company's success. The "properly technical" founder is CTO Christopher Minge.